Each time a solar-installer software company starts a project, someone creates its workspace and service account from a laptop. The team would like an automated job to do this after review. Its current pipeline credential only manages agents inside one workspace.

Organization resources in the Anthropic Terraform provider (`anthropics/anthropic`, in beta) need an organization-level credential on the Claude API. In a pipeline, that means a Workload Identity Federation rule with two properties: it carries the `org:admin` scope, and it targets a service account whose `organization_role` is `admin`.

Only the Claude Console can create a rule with that scope, so this step happens there and not in the Terraform configuration. The job then uses a federation profile, selected with `ANTHROPIC_PROFILE` or named by `profile` in the provider block. A block using this credential can't set `workspace_id`.